"The tenant may leave with notice" and "the lease is terminable by the lessee upon notification" mean nearly the same thing, yet a renters' help app marks the first as a miss. Its developer compares Claude Opus 5.6 summaries from the Claude API with lawyer-written references by counting shared words, and plain-language paraphrases keep failing.

Contextual embedding similarity suits this evaluation. The developer creates embeddings, which are vector representations of text, for both the generated summary and the reference summary. The next step is to calculate the similarity between the two vectors, often with cosine similarity. A higher score indicates that Claude's summary captures the semantic meaning and context of the reference, even when the exact wording differs.

It can sit in the same empirical evaluation as ROUGE, BLEU, LLM-based grading and human evaluation.